Two TypeScript services at a furniture retailer let Claude write long catalog entries through a tool. The developers want the text to appear while it is being generated, but one service is pinned to an old SDK release.

The setting they need is `eager_input_streaming`, which stops the Claude API from buffering a tool's input on streamed requests. For the Tool Runner (beta), the way to set it depends on the version of `@anthropic-ai/sdk`. In 0.136.0 and later, both `betaZodTool()` and `betaTool()` take it as an option. On older versions, the tool object is spread and the field is added:

```ts
// 0.136.0 and later
const tool = betaZodTool({ /* definition */ eager_input_streaming: true });

// older versions
const legacyTool = { ...betaZodTool({ /* definition */ }), eager_input_streaming: true };
```

The API stops validating the input in this mode. `betaZodTool` validates it against the Zod schema, while `betaTool()` hands `run` whatever was parsed.